**The `scope` parameter of Set Spend Limit**

`scope` tells the Claude API's beta Set Spend Limit method (`POST /v1/organizations/spend_limits`) what a limit applies to. It takes one of three objects. The `user` type selects a single member by `user_id` and is for Claude Enterprise. The `organization` type needs no ID, and the `workspace` type selects one Claude Console workspace by `workspace_id`; both are for Claude Console and in early access preview. The two ID fields hold tagged IDs.

```json
{"type": "user", "user_id": "user_01WxYzAbCdEfGhJkMnPqRsTu"}
{"type": "organization"}
{"type": "workspace", "workspace_id": "<workspace tagged ID>"}
```